**Q: On Docker Compose, our `issuer_url` points at a host named `idp`, and another setting points at an outside host named `logs`. How do I treat each when upgrading self-hosted Claude Managed Agents from 0.17.0?**

Both are dotless hostnames, but an upgrade from 0.17.0 or earlier calls for a different fix for each.

Keep `idp`. A dotless name in an `issuer_url`, a vault credential, or a URL that an existing session uses stops resolving, yet tokens and credentials depend on it. In `docker-compose.yml`, map the name to its address under `extra_hosts` for `cma-server`, and repeat the mapping for any `cma-egress` service.

Replace `logs` with its fully qualified name, provided that it doesn't also appear in one of those three places.